**Swapping the system prompt without invalidating thinking**

Thinking can't be invalidated in retained turns if none are retained. That is the basis of the safe sequence on a preserved-thinking model like claude-opus-5-6: summarize every turn, then send the new `system` or `tools` on the following request. Making the change with turns still after the summary risks their thinking, as does switching models, though the Claude API keeps accepting the block as long as the model supports on-demand compaction. The safe first step is whole-conversation compaction, in beta under `compact-2026-09-04`.